**HTTP 400 from Get RBAC Role**

An HTTP 400 response to `GET /v1/organizations/rbac_roles/{rbac_role_id}`, the Claude API call that fetches one role-based access control (RBAC) Role for Claude Enterprise organizations only, can correspond to either of two endpoint-specific codes. Because the status is identical for both, a client checks `error.details.error_code` in the body to see which one occurred. The value is either `organization_type_not_supported` or `parent_organization_required`. The Claude API's general HTTP errors remain possible on this endpoint as well.